`build_input_prompt(animal_statement)` is the Python prompt template function for the leg-counting eval in the Claude Cookbook recipe "Building evals" (March 3, 2024). It inserts the variable into an f-string between XML tags and returns a messages list that holds a single user turn for Claude:

```python
def build_input_prompt(animal_statement):
    user_content = f"""You will be provided a statement about an animal and your job is to determine how many legs that animal has.
Here is the animal statment.
<animal_statement>{animal_statement}</animal_statement>
How many legs does the animal have? Return just the number of legs as an integer and nothing else."""
    messages = [{"role": "user", "content": user_content}]
    return messages
```